**Tracking live Claude Code sessions from scripts and other windows**

A status bar, a session picker or a tmux-resurrect setup needs a machine-readable list of the Claude sessions that are live. Since Claude Code 2.1.145, released May 19, 2026, that list has come from the `--json` flag on `claude agents`:

```bash
claude agents --json
```

For people watching by eye, the same version put a count of sessions awaiting input into the terminal tab title, so an alt-tabbed `claude agents` window signaled that an agent was waiting on its user.